**How `/brand-voice:discover-brand` classifies platforms**

The brand discovery command in the Brand Voice plugin for Claude Cowork searches Notion, Confluence, Google Drive, Box, SharePoint, Figma, Gong, Granola and Slack. Its targets are brand guidelines, style guides, messaging frameworks, templates and conversation transcripts. The command sorts platforms in three ways.

**By how they connect.** Notion, Atlassian Confluence, Box, Figma, Gong, Granola and Microsoft 365 are reached through MCP servers that the plugin supports. Google Drive and Slack are native Claude integrations. When a user has no platforms connected, Claude is instructed to pass on both lists.

**Document versus supplementary.** The document platforms are Notion, Confluence, Google Drive, Box and Microsoft 365. Slack, Gong, Granola and Figma are supplementary and cannot support discovery by themselves. If they are all the user has, Claude is to stop and ask for at least one document storage platform. The command's stated reason is that brand guidelines and style guides almost always live on Google Drive, SharePoint, Notion, Confluence or Box.

**Primary file storage versus the rest.** Google Drive, Microsoft 365 and Box form a smaller group among the document platforms, and the command notes that brand documents frequently live on them. Lacking all three triggers a warning that results may have significant gaps, but discovery goes ahead.

The last two groupings differ in consequence. A user with Gong and Slack alone is stopped, whereas a user with Notion and Confluence proceeds with the warning about gaps.